Twenty minutes into a map-loading failure at a hiking app, Greta has posted nothing because she does not yet know the cause. A colleague suggests posting a guess, and another is already naming the person who shipped the last change.

The incident-response skill in Anthropic's Engineering plugin offers three tips that apply here.

The first is "Start writing immediately": don't wait for complete information, and update as more is learned. Greta can post now and revise later.

The second is "Keep updates factual." An update says what is known, what has been done and what's next, with no speculation, so the guess stays out.

The third is "Postmortems are blameless." A postmortem is the review written after resolution, and it focuses on systems and processes, not individuals. Greta's review will examine how the change reached users rather than who made it.